A native application for command-line sign-in now exists in the identity provider of a bike-share operator, whose repair-dispatch agents run on a self-hosted Claude Managed Agents server. The server itself hasn't been told about that application yet.

The connection is made in the server's settings file. Each identity provider has an issuer entry under `auth.issuers`, and terminal login needs two more fields in that entry, `login_client_id` and `login_scopes`:

```yaml
auth:
  issuers:
    - name: okta
      issuer_url: https://login.example.com/oauth2/default
      audiences: [api://cma-server]
      roles:
        - group: cma-admins
          role: admin
        - group: "eng-*"
          role: developer
      login_client_id: 0oa1b2c3d4e5f6g7h8i9
      login_scopes: [openid, cma-server.access]
```

After saving the file, the administrator restarts the servers. The two `roles` entries shown are unsafe with providers such as Google or GitHub Actions, which sign tokens for all their customers under one issuer URL.